**Runbook: preparing two shells for Linked billing samples**

*Applies to Linked billing, in beta on the Claude API, where your back end bills a customer's Claude organization by sending requests as your operator service account.*

**Confirm first.** Don't start until you have all three prerequisites: an app with client authentication, an operator service account and a default workspace; a test customer organization; and a test user who approves for it.

**Shell A, for SDK and CLI samples.** These authenticate through federation. Put the operator service account's federation settings in environment variables, including the path to the federation JWT. Then remove two variables, because `ANTHROPIC_API_KEY` and `ANTHROPIC_AUTH_TOKEN` each outrank federation when present.

```bash
unset ANTHROPIC_API_KEY ANTHROPIC_AUTH_TOKEN
export ANTHROPIC_IDENTITY_TOKEN_FILE=/run/tokens/federation.jwt
# ...plus the service account's other federation settings
```

**Shell B, for cURL requests to the Claude API.** This is the only place where `ANTHROPIC_AUTH_TOKEN` is set. Its value is your service account's access token.

```bash
export ANTHROPIC_AUTH_TOKEN="<service account access token>"
```

**Requests to `auth.claude.com`.** These use a client assertion, a JWT from your identity provider for your app's **Expected audience**. Point `CLIENT_ASSERTION_FILE` at it, or paste it where a sample says `YOUR_CLIENT_ASSERTION_JWT`.

```bash
export CLIENT_ASSERTION_FILE=/run/tokens/client-assertion.jwt
```

Export the path rather than the token's contents. The JWT in the file rotates, and the samples that use this variable open the file again for each request.

**Every sample.** Replace the sample's client ID and redirect URI with your app's, copied from its page in the Claude Console.

**Final check.** Run `env | grep ANTHROPIC_` in shell A and confirm that neither of the two unset variables appears.